**In Python, how do the server entry and the `tools` entry link up when I ask Claude for an MCP-drawn chart?**

They link by name: the toolset's `mcp_server_name` matches the server's `name`. Call the beta Messages method with `mcp-client-2026-11-21` as the only MCP beta header, which turns on images in the MCP connector.

```python
import anthropic

client = anthropic.Anthropic()

response = client.beta.messages.create(
    model="claude-opus-5-6",
    max_tokens=4096,
    betas=["mcp-client-2026-11-21"],
    mcp_servers=[
        {
            "type": "url",
            "url": "https://example-server.modelcontextprotocol.io/sse",
            "name": "example-mcp",
            "authorization_token": "YOUR_TOKEN",
        }
    ],
    tools=[{"type": "mcp_toolset", "mcp_server_name": "example-mcp"}],
    messages=[{"role": "user", "content": "Plot weekly signups as a line chart."}],
)
print(response)
```

Swap in the URL and token of a server that can draw charts. Pick one you trust, because its images reach Claude before your code can inspect them and can carry text meant to steer Claude.